To save storage, a ski-resort concierge app clears its activity logs every Sunday night. On a Wednesday, the operations manager asks why calls to Claude in Microsoft Foundry seemed to climb two weeks earlier, and the developer finds nothing left to examine.

A one-week window is shorter than what Anthropic advises. For Claude in Microsoft Foundry, Anthropic recommends logging activity on at least a 30-day rolling basis, meaning the most recent 30 days or more are always on hand. The purpose is to understand usage patterns and to investigate potential issues like this one. The developer can set up Azure's logging services within the resort's Azure subscription, then use Azure Log Analytics to query request/response logs and Azure Monitor to follow API usage, latency and error rates.